Dana leads a program-integrity team at a health plan and has a large set of paid Medicaid claims. She suspects some providers are billing in odd patterns, but she has no ordered list of whom to look at first and no evidence her investigators can check.

The fraud-detection skill in Anthropic's GitHub repository anthropics/healthcare, defined in `plugins/healthcare/skills/fraud-detection/SKILL.md`, is built for this job. It screens a Medicare or Medicaid claims corpus for fraud, waste and abuse (FWA) and produces ranked, fully-cited investigation referrals for an SIU or program-integrity team, the people who review such cases. Its description lists the requests it is meant for: running a fraud sweep, screening claims for FWA, finding billing anomalies, or generating investigation referrals over a claims dataset. Dana can ask Claude to run a fraud sweep over her claims, which is one of those requests.